**Two tool calls are waiting on me in a Claude Managed Agents session. How do I answer them, and is it one request each?**

One `events` request can carry several answers. Each is a `user.tool_confirmation` event, used both for `always_ask` pauses and for `auto` calls that pause:

```json
{ "type": "user.tool_confirmation", "tool_use_id": "sevt_abc123", "result": "allow" }
{ "type": "user.tool_confirmation", "tool_use_id": "sevt_def456", "result": "deny", "deny_message": "Read .env.example instead" }
```

Watch the ID. `tool_use_id` takes the event ID, starting with `sevt_`, of the triggering `agent.tool_use`, `agent.mcp_tool_use` or `agent.custom_tool_use` event, and not a `toolu_` ID. The optional `deny_message` reaches the agent as the rejected tool result. Confirming an event whose `evaluated_permission` isn't `"ask"` gets a 400.